**`refusal` and `schema_enforcement_failed`: tool calls that stay unexecuted**

`refusal` and `schema_enforcement_failed` identify the two kinds of response whose tool calls an application must not run when it uses Resumable Messages, the Claude API beta (header `resumption-2026-10-08`) that continues a paused turn in a later request. The first is a `stop_reason` value marking a refused response, which follows the handling defined for that stop reason. The second is rare and carries an extra rule: the application discards the whole response and doesn't add it to the turn's `assistant` message.